**Q: Quick one: full JSON Schema support for strict tools on Claude, yes or no?**

No. Strict tool use on the Claude API, enabled with `strict: true` on a tool definition, takes an `input_schema` written in standard JSON Schema format, but only a subset of JSON Schema is supported and some limitations apply. A schema that is valid JSON Schema is therefore not automatically within that subset.

Familiar keywords such as `type`, `properties`, `enum`, `required`, `description` and `additionalProperties` all appear in a working strict `get_weather` tool. For anything more elaborate, compare your schema with Anthropic's list of JSON Schema limitations before turning strict mode on.